Customers of a pest-control advice app ask about poisons and traps, and the developer wonders what happens when a safety classifier declines one of those requests. A sketch for rerouting declined requests to a second model is already on the whiteboard.

If the app's self-hosted Claude Managed Agents server uses the `anthropic` inference provider, server-side model fallback already does this: another Claude model can answer the declined request. The server asks for it by default, so there is nothing to switch on. Four limits matter to the design. Agents that pin an inference region are excluded from the default. Anthropic picks the fallback model, and it might be less capable than the agent's own. No event reports that a fallback occurred. And `bedrock`, `vertex`, `foundry`, and `gateway` have no fallback; there, a declined request ends the turn with a refusal.